**When a design is too deep or too long for Claude's chat**

Breadcrumb trails, drill-in screens, and multiple views count as deep navigation, and Anthropic's guidelines list them among the patterns to avoid in an MCP App, an interactive UI embedded in Claude's conversational flow. The same list includes lengthy or static material that people would be better off viewing externally. Complex workflows with many steps are also on it when they go beyond what the MCP App's display mode can hold.